# Lab: break an MCP tunnel stack on purpose

This exercise uses a disposable Docker Compose stack for MCP tunnels on Claude Platform, a research preview feature. In the stack, cloudflared holds the outbound connection to the tunnel edge, and the proxy (`mcp-proxy`) routes requests to your upstream MCP server. Introduce one fault at a time, record the message, and repair it.

**Fault 1: remove cloudflared's target.** Strip `--url http://localhost:8080` and `network_mode: "service:mcp-proxy"` from the cloudflared service. With no local target, cloudflared logs `No ingress rules were defined` and callers receive HTTP 500. Restore both settings.

**Fault 2: misspell the domain.** Change one character of `tunnel_domain` in `config.yaml` and restart the proxy. It logs `no route for host`. Copy the exact domain back from the tunnel detail page and run `docker compose restart mcp-proxy`. An edit that isn't followed by a restart can produce the same log line.

**Fault 3: turn `routes` into a YAML list.** The proxy exits with `cannot unmarshal !!seq into map[string]string`. Return to the name-to-URL map:

```yaml
routes: { name: http://host:port }
```

**Fault 4: tighten the key.** Give `data/tls.key` mode `0600`. Because the proxy container runs non-root, it exits with `open /data/tls.key: permission denied`. Repair it with:

```bash
chmod 644 data/tls.key
```

**Control: break nothing.** On the repaired stack, run `curl https://<proxy>:8080`. It fails with `wrong version number`, and that result is expected: the port is a plaintext WebSocket listener, and TLS runs inside the WebSocket stream. Confirm each repair through a Managed Agent or the Messages API.